**Keeping the main context lean on long tasks**

A long or expensive job in the Claude Agent SDK may run through many turns, each one a pass in which Claude produces output and any tool results are fed back to it. When part of such a job stands on its own, it does not have to be carried out inside the main agent's context. Moving that isolated work elsewhere so the main context stays lean is what subagents are for.